**What does the Excel number in skill analytics count?**

*`office_metrics.excel` has one number in it. Users? Invocations? Exact?*

Sessions. In the Get Skill Usage response (`GET /v1/organizations/analytics/skills`, for Claude Enterprise organizations using an API key with the `read:analytics` scope), every Office product entry under `office_metrics`, whether `excel`, `outlook`, `powerpoint` or `word`, carries `distinct_session_skill_used_count`. That is the number of distinct Office Agent sessions in which the skill was used.

Two caveats apply. In date-range mode, where you send `starting_date` and optionally `ending_date` instead of a single `date`, the count is approximate, with a typical error under 2%. On aggregated rows where a distinct count cannot be computed, the field is null.

```json
"excel": { "distinct_session_skill_used_count": 0 }
```